On a Claude Code self-hosted runner, a `claude -p` run launched from within a session has an ID and a transcript of its own. To have the inner run share the enclosing session's ID and transcript, put a variable in the runner's environment: `CLAUDE_CODE_DISABLE_NESTED_SESSION_ID`, set to `1`. Support starts at Claude Code v2.1.317. This command prints the value in the shell where it was set:

```bash
echo $CLAUDE_CODE_DISABLE_NESTED_SESSION_ID
```